Grading criteria for a deployment's defined outcome can either be written into the Terraform configuration or kept in a file and referenced by ID. Written criteria go in a `text` object as the string `content`, while a referenced file goes in a `file` object as `file_id`. In the Anthropic Terraform provider, these are the two options for `initial_events.user_define_outcome.rubric` on `anthropic_beta_deployment`.

```terraform
user_define_outcome = {
  description = "A daily order summary."
  rubric      = { file = { file_id = "..." } }
}
```